A customer's own bucket and key for Enterprise Frontier Safeguards (EFS) are set up by following steps that your Anthropic account team provides, when you work on Claude Models on Google Cloud (Anthropic managed) or Claude Platform on AWS. Request those steps early: the account team should be asked before the customer creates anything, whether that is the bucket or the key.